**Found this in a colleague's Python script. What does it return, and why the `or 0`?**

```python
[m for m in client.models.list()
 if m.capabilities and m.capabilities.thinking.types.adaptive.supported
 and (m.max_input_tokens or 0) >= 200_000]
```

It filters the Claude Models API listing down to models that support adaptive thinking and have a context window of 200,000 tokens or more. The loop runs directly over `client.models.list()`, which auto-paginates in the Python SDK. `m.capabilities and` skips any model whose `capabilities` is `None`. The next condition reads the `.supported` flag for the `adaptive` thinking type. `max_input_tokens` is the context window, and `or 0` substitutes zero for an empty value, so such a model fails the comparison and is left out.